**Worked Example: One Memory Store Call in Python, TypeScript and Go**

Suppose a team wants its Claude Managed Agents sessions to share user preferences. The feature for this is the memory store (public beta), a workspace-level set of text documents that outlives any single session. With `client` as the Python SDK client, creation takes a name and a description:

```python
store = client.beta.memory_stores.create(
    name="User Preferences",
    description="Per-user preferences and project context.",
)
print(store.id)  # memstore_01Hx...
```

The printed `store.id` begins with `memstore_`. A teammate working in another language calls the equivalent method:

- TypeScript: `client.beta.memoryStores.create({...})`
- Go: `client.Beta.MemoryStores.New(ctx, ...)`

Two details of the Python call deserve attention.

First, the `description` string goes to the agent. It is how the agent learns what the store contains, so its audience is the model and not a colleague browsing the workspace. "Per-user preferences and project context." tells the agent what it will find. A label such as "Sam's store, second attempt" would tell it nothing about the contents.

Second, the code sets no beta header. Memory stores ship under `agent-memory-2026-07-22`, and the SDK adds that header automatically to every `client.beta.memory_stores.*` call. Developers who already use Managed Agents may be tempted to add `managed-agents-2026-04-01` as well. They should not, because a memory store request that carries both headers is rejected with a 400.